# How to build a first Claude Code plugin with plugin-dev

The plugin-dev toolkit is Anthropic's set of skills for developing Claude Code plugins. Its README gives this install command:

```bash
/plugin install plugin-dev@claude-code-marketplace
```

For development, it can be used directly from a directory instead:

```bash
cc --plugin-dir /path/to/plugin-dev
```

## Quick Start

Each of the three steps consists of asking for something, and a skill responds.

1. Plan the structure. Ask "What's the best directory structure for a plugin with commands and MCP integration?" and the plugin-structure skill gives guidance.
2. Add MCP (Model Context Protocol) integration, if the plugin needs it. A question such as "How do I add an MCP server for database access?" brings examples and patterns from the mcp-integration skill.
3. Implement hooks, the plugin's event-driven automation, if needed. For "Create a PreToolUse hook that validates file writes", the hook-development skill supplies working examples and utilities.

## The full workflow

The toolkit's development workflow is longer, with five stages. It starts with designing the structure, meaning the manifest and layout, using plugin-structure. Adding components comes second: commands, agents, skills and hooks, with guidance from all the skills. The third stage integrates services through MCP servers with mcp-integration, and the fourth adds automation (hooks and validation) with hook-development and its utility scripts.

Test & Validate is the last stage, and it uses three hook-development utilities:

```bash
./validate-hook-schema.sh hooks/hooks.json
./test-hook.sh my-hook.sh test-input.json
./hook-linter.sh my-hook.sh
```